**Q: My read-only role, `anthropic-efs-reader`, has S3 permissions, yet our EFS bucket refuses it. Why?**

The name is the cause. In customer-owned storage for Enterprise Frontier Safeguards (EFS, in beta), the bucket policy that the setup file creates refuses every IAM role whose name begins with `anthropic-efs-`. The only exceptions are the roles that belong to that setup, and yours isn't one of them.

Use a role without that string. The rule covers role paths as well as role names, so check both. It also applies to whichever role deploys the CloudFormation or Terraform setup file.